**Anthropic's support for users during Claude model transitions**

Anthropic's approach to Claude model transitions begins by recognizing that losing access to a model comes with costs to many users. The costs fall particularly on those who have come to value the unique character or capabilities of a specific model on a personal level. Anthropic aims to provide such users with resources, tools and guidance that minimize these costs and make transitions between models as smooth and seamless as possible.